An application that depends on web search, web fetch, code execution, or advisor cannot use those tools through the `bedrock-mantle` endpoint of Claude in Amazon Bedrock, because these four are server-side tools and the endpoint doesn't offer them. An application built on the Text editor, Memory, Computer use, Browser use, or Bash tool is in a better position: each of these falls under the tool use feature that `bedrock-mantle` does support.